**Q: I added the deployment mode to the config that our bootstrap server hands to Claude Desktop, and nothing changed. Did I get the JSON wrong?**

The JSON may be fine, because the problem is where you put it. Claude Desktop v4.16336.0 (2026-11-03) added `deploymentMode`, an enum key in the managed configuration, and the app takes it from only two places: device management or a local configuration file. When a bootstrap server serves a value for it, that value is ignored.

Move the setting into your MDM profile under the key name `deploymentMode`, or into a local file, where it sits inside `authentication`:

```json
{
  "authentication": {
    "deploymentMode": "3p"
  }
}
```

The three accepted values are `any`, `3p` and `1p`.